An IT director at a furniture retailer has finished installing a new AI tool, and it runs without errors, yet the buying team still works exactly as it did last year. Anthropic's Enterprise AI Transformation Guide for Retail speaks to this gap. It states that technical solutions alone cannot drive transformation, and that people, processes and workflows must evolve alongside the technology. The guide makes the point right after listing the stakeholders whose support a retailer needs, from executives to frontline staff. For the director, this means the installed software is one part of the work, and the buyers' routines, the team's processes and the people themselves have to change together with it.